**Rolled back self-hosted Claude Managed Agents to a release that does support grants. Server still won't start. We set `client_id`. Related?**

It can be. Workload authorization grants (WAG, in beta) let the server get an OAuth access token for each agent, and their server setting is `agent_identity.wag`. A release that lacks `client_id` under that setting can't start if `client_id` is set.

So check more than whether the target release has grants at all. Find out whether it has `client_id` under `agent_identity.wag`, and if it doesn't, remove `client_id` before starting it. This failure is separate from the one on 0.17 or earlier releases, which lack grants entirely and can't start if `agent_identity.wag` is set.